A wind farm operator's developer capped incoming requests at 5 MB on the service that approves staff conversations with Claude, figuring no chat could be larger. Then technicians began attaching full turbine manuals.

The service is an AI security server for Inference hooks, available only to Claude Enterprise organizations: Anthropic sends it each governed request, and it answers allow or deny. Anthropic sends transcripts untruncated, so long conversations with big attachments make big bodies. The model's context window keeps them under about 10 MB in practice, but the protocol permits up to 64 MiB.

The cap matters because a rejected body counts as a webhook failure. Under **Allow the request** failure handling, the oversized prompt would reach the model with no inspection at all. The developer raises the limit to cover 64 MiB.